**Every quarter we re-explain our grant report format to Claude. Is there a way to teach it once, and who controls that?**

Use a skill. Claude skills are packaged instructions and reference files that teach Claude how your organization does a specific task, such as "draft a grant report in our format." For your case, the skill would hold the instructions for the report along with the reference files that show the format. On Claude Team and Enterprise plans, Owners decide who can create, share and publish skills. If you aren't an Owner, ask one what your organization allows before you plan to build the skill or pass it on to colleagues.